Keiko sells vintage sewing patterns, and one repeat buyer has ordered from her twice. She refunded one of those orders; the other stands. When the buyer writes in with a complaint, grabbing the latest payment seems like the obvious shortcut.

The gotchas file for the ticket-deflector skill in Anthropic's small-business plugin warns against exactly that shortcut. A customer with two orders, one refunded and one not, will break a simple "most recent" lookup of PayPal transactions and produce the wrong draft. The file marks auto-picking the most recent transaction and proceeding without telling the owner as the bad approach. What it asks of Claude in Keiko's situation is to show her every matching transaction, ask which one the message concerns, and hold off on drafting until she confirms.